# Why the daily-production-report skill refuses to schedule the plant

Claude for Manufacturing is a plugin in Anthropic's `anthropics/claude-plugins-official` repository on GitHub. Its README describes it as a reference implementation that is not actively maintained and is provided AS IS, without warranty. One of its skills, daily-production-report, can suggest moving a job in the shop schedule. That suggestion is called a reschedule proposal, and the skill has Claude load the reference file `reschedule-scope.md` before proposing any schedule move.

The file sets its limit early: "This is not finite-capacity scheduling." Its argument is that producing an optimal shop schedule is a constraint-optimisation problem. A language model asked to solve it, the file says, will hand back a schedule that looks plausible and quietly violates constraints. The file rates that outcome "worse than returning nothing," because a scheduler who accepts the schedule discovers the violation on the floor. At that point the report has caused a problem it was supposed to report.

From this reasoning comes a line that the file says is drawn "deliberately rather than apologetically." Four things fall outside it: re-optimising the day, sequencing every job across every cell, balancing load across the plant, and anything presented as optimal. Four things fall inside it. The proposal may offer one or two specific moves. It may move one job and trace what that move displaces. It names what still misses its date once the move is made. It is presented as checked, and the checks are listed.

A move that stays inside the line is still only a draft for the scheduler. It is never applied to any system, and the skill writes nothing to a system of record. The file sums up the skill's role as "It reports, prices, and proposes."